The `id` on a `tool_use` block identifies one tool call in the Claude Messages API, with a value such as `toolu_abc123`. Its job is to link the call to its result. When the caller builds the `tool_result` block that returns the tool's output, it copies that exact value into `tool_use_id`.

```json
{"type": "tool_use", "id": "toolu_abc123", "name": "get_weather", "input": {"location": "Paris"}}
```

```json
{"type": "tool_result", "tool_use_id": "toolu_abc123", "content": "72°F and sunny"}
```